# Three Sizes of Build for a Feature on Claude Platform

A developer who adds a Claude-powered feature to a product chooses among three forms: a single request, a workflow, and an agent. Larger builds often produce better results, but they also tend to cost more and to leave customers waiting longer. The three forms are told apart by who decides what happens once Claude has answered.

**Single request.** This is one Messages API request with one answer back. Nothing follows it, so Claude's answer is the result. The request can hold more than the bare input. For a support ticket, it can also carry help articles that the developer's code looked up for that ticket, and a few past replies as examples to follow. Built this way, a single request is usually enough for many features.

**Workflow.** Here the developer's code decides. It sends several requests in an order written ahead of time. When a second request cannot start until the first finishes, the customer waits longer than with a single request. The developer accepts that delay in exchange for more accurate replies, and a test has to show that the accuracy is really there.

**Agent.** Claude decides, choosing each next step and which tools to use. An agent costs more, and one mistake can build on another. Its freedom to choose is what makes it useful and also what makes it harder to test. Since it may run for many steps, the developer needs some trust in its decisions.

The order of adoption follows from these costs. Begin with a single request, the simplest option, and move to the next form only when a test shows that the simpler one falls short.